Choosing between an SDK-rendered and a self-rendered Custom UI, understanding how Custom UI rendering uses child HWNDs, D3D, layout and events, and finding a service in a 4-level deep singleton tree are three conceptual questions for Zoom Windows Meeting SDK developers. They are answered in `custom-ui-vs-raw-data.md`, `custom-ui-architecture.md` and `singleton-hierarchy.md` respectively. These files sit beside the architecture pattern in `concepts/` of zoom-meeting-sdk-windows, a skill of the partner-built Zoom plugin in anthropics/knowledge-work-plugins.